**Whole organization or one workspace: choosing the rate limit report**

The scope of the question picks the method. Asking what limits apply across an Anthropic organization needs no ID, while asking about one workspace needs its `wrkspc_...` ID. Results can optionally be narrowed with `model`, for example `"claude-opus-5-6"`, or with `group_type`. In Python, the Claude Admin API answers the first question with `rate_limits.list` and the second with `workspaces.rate_limits.list`, and each list is paginated.

```python
org = client.beta.organization
org_limits = org.rate_limits.list(model="claude-opus-5-6")
workspace_limits = org.workspaces.rate_limits.list("wrkspc_...")
```